**Checking who created or changed any Salesforce record**

Whatever the object type, a Salesforce record can be checked for when it was created and by whom, when it was last modified and by whom, and whether it is deleted. Creation is in `CreatedDate` and `CreatedById`, the latest modification in `LastModifiedDate` and `LastModifiedById`, and deletion in `IsDeleted`. Together with `Id` and `SystemModstamp`, these make up the set that the claude-tag-plugins salesforce-api skill reference says is present on every sObject.